**Three founder blind spots compared**

The Idea stage chapter of Anthropic's Founder's Playbook describes several ways a founder's early research can go wrong, and it pairs each with a way of using Claude.

| Blind spot | What happens | What the playbook recommends |
|---|---|---|
| Untested assumptions | Interviews become a search for confirmation | Ask Claude to argue against the idea first |
| Competitor neglect | Others' work is systematically underweighted | Ask Claude to argue that a competitor wins |
| Future-facing questions | Interviewees say what they think they would do | Ask about the relevant past |

Untested assumptions are handled before customer discovery starts. A founder asks Claude to find evidence that refutes the hypothesis, which the guide says can bring up negative market signals, failed competitors, customer behavior patterns, and structural obstacles that a supportive synthesis would have quietly deprioritized. Using Claude as a structured devil's advocate is, in the playbook's words, "a core use case at every stage of the AI startup life cycle."

Competitor neglect comes from intense focus on one's own vision and execution. Here the founder requests the most compelling case for a rival succeeding while the founder fails, including reasons the founder's differentiators may not be as defensible as they seem.

The third problem arises in the interview itself. Asking "would you use something like this?" is what the playbook calls a rookie founder mistake, and it offers "tell me about the last time you dealt with this problem" as the better form. The guide says Claude can flag draft questions that lead the respondent or are too broad, and can help write follow-ups that drill into deflections and vague answers.